**How to check the outcome of an admin action in Claude Enterprise**

After an Admin API script has run against a Claude Enterprise (claude.ai) organization, each kind of action is checked in a different place.

**A member was signed out everywhere (beta).** Search for the event `org_user_trusted_devices_revoked`. A completed API sign-out is logged under this name, as is the **Sign out everywhere** action on the Members page, and it shows up in the audit log export that owners download in claude.ai. Organizations that have the Compliance API also see it in the Activity Feed, along with how many trusted devices (devices registered as trusted for sensitive actions) and sessions were ended. A request that stopped partway is missing from the audit log, but the Activity Feed lists it with `completed` set to `false`.

**An invite was sent.** Fetch it by ID with `GET /v1/organizations/invites/{invite_id}`, using an Enterprise Admin API key that has `read:members`. In the Python SDK:

```python
client = anthropic.Anthropic()

invite = client.organization.invites.retrieve("invite_01QrStUvWxYzAbCdEfGhIj")
print(f"{invite.email}: {invite.status}")
```

**A group was changed.** Call `GET /v1/organizations/rbac_groups` with `read:rbac_groups`. The response holds `data`, `has_more` and `next_page`, and each entry in `data` has `type: "rbac_group"`, `id` (prefix `rbac_group_`), `name`, `source_type`, `role_ids` (prefix `rbac_role_`), `created_at` and `updated_at`. If a rename, deletion or membership change came back as 400, read `source_type`. A `"scim"` group belongs to the identity provider that provisioned it and is read-only here. A `"direct"` group, created in claude.ai organization settings or through the API, accepts every group endpoint.